**Following the error's advice and getting a second 400**

A developer on Claude Fable 5.2 reads that a `thinking` block "is bound to a different conversation", adds the suggested setting to the body, and resends:

```
thinking.block_binding.prefix_mismatch_behavior: "drop_block"
```

The Claude API answers with a new 400 that ends `block_binding: Extra inputs are not permitted`. The setting is a valid way to recover from edited history, but the field is accepted only under a beta, and this request left the beta header out. The missing `anthropic-beta` value is `thinking-binding-controls-2026-08-01`.